**Questions about gateways and credentials in commerce-agents**

These answers concern Anthropic's `commerce-agents` repository, whose shopping and merchant agents run on the Messages API, the Claude Agent SDK, and Managed Agents.

*`ANTHROPIC_BASE_URL` is exported. Does the Managed Agents deploy script use it?*
The script has its own variable. `scripts/deploy_managed_agent.sh` sends its requests to `ANTHROPIC_API_URL`, falling back to `https://api.anthropic.com`, and it takes its key from `ANTHROPIC_API_KEY`. `ANTHROPIC_BASE_URL` is read by the other two paths, the Messages API runtimes and the Agent SDK runtimes.

*Our gateway already handles `/v1/messages`. Is that enough for Managed Agents?*
No. A gateway limited to `/v1/messages` does not serve the Managed Agents path. It needs to proxy the multipart `/v1/skills` endpoint and `/v1/agents`. For the host application it must also carry `/v1/environments`, `/v1/sessions`, and the session event stream, and it has to leave the `anthropic-beta` headers intact.

*A gateway signs our requests to Bedrock's Mantle endpoint. What changes for the Agent SDK runtimes?*
Mantle is selected with `CLAUDE_CODE_USE_MANTLE=1`, draws credentials from the AWS standard chain, and takes `anthropic.` model ids. When a gateway does the signing, set `CLAUDE_CODE_SKIP_MANTLE_AUTH` to `1`. The other optional variable for this target is `ANTHROPIC_BEDROCK_MANTLE_BASE_URL`.

*Can either agent be exercised before any key or gateway exists?*
Yes. Script the model with `commerce_common.testing.FakeClient`, which lets the shopping agent or the merchant agent run with no credentials at all.